**Q: I've done plenty of Win32 work, so I figured the rectangle I pass to `SetPos` on a Zoom Meeting SDK Custom UI video element should be in screen coordinates. Correct?**

It should not. The partner-built Zoom plugin in anthropics/knowledge-work-plugins states that, in Custom UI mode of the Zoom Meeting SDK for Windows, video element positions are RECTs relative to the video container's client area, not screen coordinates.

The video container is the rendering surface made by `CreateVideoContainer`, and video elements are logical render regions within it rather than separate windows. A RECT beginning at `0, 0` therefore starts at the container's own origin. The plugin's example places the active speaker this way, with `width` and `height` taken from the container's client rectangle:

```cpp
RECT activeRect = { 0, 0, width, (int)(height * 0.7) };
pActiveElement->SetPos(activeRect);
```